**"Async" means my 20-minute build can run in one `bash` call, right?**

*That was my reason for trying async tools in Claude Managed Agents.*

No. Async tools (Managed Agents beta, header `managed-agents-2026-04-01`) let the agent make calls from scripts, but each call keeps its time limit. A `bash` call gets about 5 minutes, so a 20-minute build won't fit inside one. An MCP tool call gets about 4 minutes, or about 5 if the MCP server keeps streaming its response.

Async tools change the value of exactly one limit: the time limit for a call that becomes an MCP Task. Every other limit has the same value as it has without them.